Booting one runner per session in a Claude Code self-hosted environment (Team and Enterprise plans, public beta) calls for two things on the host that will coordinate it: a file holding the environment secret, and a directory with an executable `spawn-runner` script that submits workloads to your platform. With the secret at `/etc/claude/environment-secret` and the script in `/etc/claude/hooks`, both paths are passed to the `orchestrator` subcommand of `claude self-hosted-runner`:

```bash
claude self-hosted-runner orchestrator \
  --environment-secret-file /etc/claude/environment-secret \
  --hooks-dir /etc/claude/hooks
```